`InvalidRequestError` is the error that version 2026-07-28 of the Model Context Protocol (MCP) specification defines for a message that is not a valid request object. Its JSON-RPC error code is -32600. The error is returned when the structure of the message fails the requirements that JSON-RPC 2.0 sets for a request. Two examples are a request that leaves out a required field such as `jsonrpc` or `method`, and a request that gives one of those fields an invalid type.